**New to this. All our part numbers start with PN-, so will Claude for Manufacturing spot that and limit itself to them automatically?**

It is meant to propose that, but not to adopt it without you. In Claude for Manufacturing onboarding, the plant's ERP scope is three answers, each confirmed by the user and never taken from a pattern alone: the subsidiary, where the account has more than one; the locations that are this plant, by name or ID; and which items are its parts, given as an item class, a prefix such as `PN-`, or a list. Claude proposes from what it saw, for example "10 items start `PN-`; are those your parts?", and records the reply. The `data-consolidate` skill scopes every pull by these answers. If they are missing, it reports "scope not set" as a gap and never guesses a scope.